**Q: What values can the state of a cell take in a patent chart made with the litigation-legal `/claim-chart` skill?**

A: There are eight. In Step 3 of its patent workflow, the `/claim-chart` skill in Anthropic's litigation-legal plugin tells Claude to give each cell one of these states:

- `mapped`
- `mapped-doe`
- `partial`
- `not-found`
- `needs-evidence`
- `construction-dependent`
- `anticipation`
- `obviousness-combination`

The "doe" in `mapped-doe` refers to the doctrine of equivalents. State is recorded separately from the mapping label, so one row can carry a mapping of `literal-construction-dependent` and a state of `mapped`, as the skill's example dependent-claim row does. The closing summary reports element counts by state.